# Subagents in Claude Managed Agents

An agent in Claude Managed Agents can be allowed to spawn session threads, each of which runs an agent of its own. The beta Agents API governs this ability through the multiagent subagents setting, whose type is `BetaManagedAgentsMultiagentSubagentsParams`. The setting has two variants, distinguished by `type`. With `type: "enabled"` the agent can spawn session threads, and with `type: "disabled"` it cannot.

A spawned thread runs one of two kinds of agent. A predefined agent is a saved agent that appears in the setting's `predefined_agents` list. An inline agent is one that the spawning agent defines at the moment it spawns the thread, and it is not saved.

Two optional fields on the enabled variant control these kinds. The field `inline_agents` decides whether the agent may define inline agents when spawning threads, and its default is enabled. The field `predefined_agents` is an array of at most 20 entries naming the saved agents that may be spawned. Its default is null, and an empty list means the same thing as null: no predefined agents.

The smallest enabled setting therefore permits inline agents and lists no predefined ones:

```json
{"type": "enabled"}
```

One rule ties the two fields together. If `inline_agents` is disabled, `predefined_agents` must name at least one agent. A null or empty list does not meet that rule, because both mean that there are no predefined agents. To stop an agent from spawning threads altogether, the disabled variant is the one to use:

```json
{"type": "disabled"}
```